Passing `--plugin-dir` or `--plugin-url` for a plugin that is already installed under the same name normally makes Claude Code skip the installed version and use the flag's version for the session. If the installed version loads anyway, check two causes. Managed settings may lock that plugin name, or an earlier `claude plugin disable <name>@inline` may have turned off the flag-loaded copy, which Claude Code calls a session-only plugin.